The signature system in Claude's extended thinking attaches a cryptographic signature to every thinking block, the block that contains Claude's reasoning. Its purpose is to prevent tampering. Claude relies heavily on the thinking content when it generates responses, so keeping that content unmodified is crucial for safe and consistent behavior. The Claude Academy course "Claude with Google Cloud's Vertex AI" gives this as the security reason for the signature.